A clinic's plain-language standards, its supervision style and its contact information all shape a routine client letter, and in the legal-clinic plugin of Anthropic's anthropics/claude-for-legal repository they come from one configuration file:

```
~/.claude/plugins/config/claude-for-legal/legal-clinic/CLAUDE.md
```

Loading that file is the first instruction to Claude in the `client-letter` skill. The remaining instructions are to pick the template that fits the letter type, check the text for plain language, and deliver output that carries an AI-assisted label along with supervision routing.